`app/retry.py` is the file that the Claude Cookbook's scheduled repository reviewer (Claude Agent SDK, Python) plants between its first and second cycles. It holds a retry loop with no limit, and the first run never read it. Catching the bug proves that the resumed follow-up looked at the repository as it stands now instead of answering from files it already knew. Alongside it, the recipe adds a zero guard to `app/math_utils.py`, and that earlier finding should come back as resolved.

```python
import time

def fetch_with_retry(fetch):
    while True:
        try:
            return fetch()
        except ConnectionError:
            time.sleep(1)
```